**Who answers branding questions for Claude Managed Agents partners?**

*Got a naming case that the allowed and disallowed lists don't clearly settle. Who do I ask?*

Contact the Anthropic sales team at https://www.anthropic.com/contact-sales. Sales is the contact for questions about branding compliance when you integrate Claude Managed Agents (beta). Before writing, check whether the guidelines already decide your case. The allowed forms are "Claude Agent", "Claude" within a menu labeled "Agents", and "{YourAgentName} Powered by Claude" for an existing agent name. The disallowed items are "Claude Code", "Claude Code Agent", "Claude Cowork", "Claude Cowork Agent", and ASCII art or visuals that mimic Claude Code. If your proposed name or design still falls between those lists, bring the question to the sales team.